Marisol owns a twelve-person landscaping company and keeps her payroll and staff records in Gusto. She already uses Claude for other work and wonders whether she can ask it about those records directly.

The Claude marketplace on claude.com lists a plugin for this, named Gusto, with the tagline "Query and analyze your Gusto data." A plugin here is an add-on that gives Claude a set of tools for an outside service. The Gusto plugin connects Claude to a user's Gusto account so that the user can query and analyze payroll and people data. Marisol would open the listing at https://claude.com/marketplace/plugins/gusto and choose "Add to Claude," which opens in a new tab. The connection is to her own Gusto account, so the data available for her questions is her company's payroll and people data.